**Sample body for an Inference hooks upload request, content sharing off?**

Below is a file frame, the request Anthropic sends your AI security server before storing an upload. It applies to Claude Enterprise organizations with **Check files** on (file checks are in beta). Here **Send file content** is off, so `content` has `type` `"not_sent"` and `reason` `"not_enabled"`. Name, type, size and labels still arrive, and there is no `messages` or `model`.

```json
{
  "type": "file",
  "request_id": "req_def456",
  "tenant_id": "11111111-1111-1111-1111-111111111111",
  "session_id": "22222222-2222-2222-2222-222222222222",
  "actor": {
    "type": "user",
    "id": "user_01AbCdEfGhIjKlMnOpQrStUv",
    "email_address": "alice@example.com",
    "groups": [{ "name": "Finance" }]
  },
  "source": { "application": "claude-ai", "client": "web" },
  "metadata": {},
  "file": {
    "file_name": "q2-report.docx",
    "media_type": "application/vnd.openxmlformats-officedocument.wordprocessingml.document",
    "size_bytes": 48213,
    "sensitivity_labels": {
      "type": "found",
      "labels": [
        {
          "type": "mip",
          "label_id": "33333333-3333-3333-3333-333333333333",
          "entra_tenant_id": "44444444-4444-4444-4444-444444444444"
        }
      ]
    },
    "content": { "type": "not_sent", "reason": "not_enabled" }
  }
}
```